Helm teardown of an MCP tunnel on Claude Platform (research preview) has three ordered steps. First, uninstall the release to stop the tunnel stack:

```bash
helm uninstall mcp-tunnel -n mcp-tunnel
```

Second, open the **MCP tunnels** list in the Claude Console and archive the tunnel. Third, delete the Kubernetes Secrets that store its credentials:

```bash
kubectl -n mcp-tunnel delete secret \
  mcp-tunnel mcp-tunnel-token mcp-tunnel-cert \
  --ignore-not-found
```

The last command lists the Secret names from both the programmatic and the manual setup, so it covers whichever ones apply.